**We're writing the operations runbook for an MCP tunnel in Claude Enterprise. Is there anything capped or time-bound that we should plan around, or can we leave that chapter out?**

Keep the chapter, because both kinds of constraint exist. The credentials of an MCP tunnel in Claude Enterprise have set lifetimes, and maximums apply as well. Tokens and certificates both expire, so the runbook needs an owner for tracking those dates. The tokens you'll meet are connect tokens and setup tokens; a setup token accompanies each run of the `setup` component against `api.anthropic.com`. Copy the exact lifetimes and maximums from Anthropic's "Limits and credentials" reference rather than estimating them, and use "Expiry and renewal" for tracking when each token and certificate runs out.